**Memo to product: what a faster research assistant would cost us in quality**

You asked whether our research assistant, a single Claude Opus 5.5 agent on the Claude API, can answer sooner without getting worse. Anthropic's measurements from September 24, 2026, point to a trade.

The method has two parts. The task in the first `user` message gets a blank line and then this sentence: "Time matters here: do not spend time that can be avoided, and the earlier a correct result is obtained, the better." Each request also shows the agent the elapsed seconds, as in `[elapsed 252s]`.

The test closest to our use is DRACO, a benchmark of 100 deep-research tasks scored from 0 to 100 against expert-written rubrics. With both additions at `medium` effort, the model's default:

- The typical task finished in 47% less time and cost 60% less.
- Average cost per task went from $1.13 USD to $0.44 USD.
- The score fell 4.1 points, with a 95% interval of 2.9 to 5.2 points lower.

The other route to speed is setting effort to `low`. That saved more time and money than the two additions, and it gave up more score. At `medium` with the sentence and clock, Claude Opus 5.5 outscored `low` by 9.2 points on DRACO, by 2.5 on Humanity's Last Exam (expert-written questions with exact answers), and by 11.0 on a set of 70 research-level physics problems. In exchange, the typical task ran 1.2 to 3.2 times as long as at `low`.

The decision we need from you is how many points of answer quality a shorter wait is worth.